A news-digest startup on Claude Platform on AWS opens AWS Cost Explorer and finds one combined figure. The founder wants to know which model and which workspace drove it, and a developer has begun logging token counts to a spreadsheet.

The detail lives in the Claude Console. AWS Cost Explorer reports an aggregated Claude Consumption Unit (CCU) line item, and invoices are managed by AWS Marketplace. For the split, the **Cost** page breaks spending down by model and by workspace, the region-bound unit that requests target. The **Usage** page reports token usage by model, workspace, and dimension.

If the developer sends a test request and sees nothing on **Usage** right away, that is expected: data can lag a request by a few minutes. Both Console roles, Admin and Developer, can read usage and cost information.